`println!()` and `print!()` must never appear in a STDIO-based Model Context Protocol (MCP) server written in Rust. Both macros write to standard output (stdout). A STDIO server exchanges JSON-RPC messages over standard input and output, so extra text on stdout corrupts those messages and breaks the server. The rule applies to STDIO-based servers; HTTP-based MCP servers may log to stdout.

```rust
// Bad (STDIO)
println!("Processing request");
```